The checklist step **Prove your domain** gives a head start on publishing a Linked billing app (Claude Platform OAuth, beta). It appears on the app's page in the Claude Console, and it lets you set the homepage and obtain the DNS record that shows you control that domain before you submit anything. Use it early: a DNS change can need as long as 48 hours to take effect.